**Decision guide: choosing an output pattern for a skill**

Skill authors can use these questions to choose among the approaches in output-patterns.md, a reference file of the skill-creator skill in Anthropic's anthropics/financial-services repository.

**Must the output follow a fixed structure, as API responses or data formats do?** Write a strict template. The file's sample introduces it with "ALWAYS use this exact template structure:" and then defines what goes in every section. The executive summary is a one-paragraph overview, the key findings are bullets backed by supporting data, and the recommendations form a numbered list of specific, actionable items.

**Would the output benefit from adapting to the case at hand?** Write a flexible template. The sample for this situation starts with "Here is a sensible default format, but use your best judgment:". Placeholders such as "[Adapt sections based on what you discover]" and "[Tailor to the specific context]" replace the detailed contents, and the final line reads "Adjust sections as needed for the specific analysis type."

**Does moving between the two require new headings?** In the file's samples it does not. Both report templates consist of an analysis title and three sections named Executive summary, Key findings and Recommendations. The wording around and inside those sections sets how far the output may depart from the skeleton.

**Does quality depend on seeing finished samples?** Use the Examples Pattern, which puts input/output pairs in the skill. The file demonstrates it with a commit-message instruction containing two pairs, whose outputs begin "feat(auth): implement JWT-based authentication" and "fix(reports): correct date formatting in timezone conversion". A style rule closes that sample: type(scope): brief description, then detailed explanation.